A furniture retailer's chat assistant first helps customers shop and later walks them through assembly. Its developer gives Claude product-search functions for the first stage and swaps in manual-lookup functions for the second. Every swap forces the whole conversation to be processed afresh.

On the Claude API, tool definitions render at position 0 of the prompt, ahead of `system` and `messages`. Prompt caching matches from the first byte forward, so adding a tool, removing one or only reordering the list invalidates the entire cache. The assistant should send one fixed list containing both groups of tools and express the stage some other way. One option is to give Claude a tool that records the transition between modes. The other is to pass the mode as message content:

```json
{"role": "user", "content": "Mode: assembly help. How do I attach the legs?"}
```